**How the Activity Feed describes Claude Tag**

The Claude Tag API is a beta feature offered only to Claude Enterprise organizations, and its beta header is `experimental-claude-tag-2026-10-21`. Claude Tag can be changed through this API or in claude.ai, and both routes record the same Activity Feed events. A single query of the feed therefore finds changes from either place. A few changes are exceptions, and replacing a secret is one of them.

Event names use their own vocabulary:

| Word in the event name | What it refers to |
| --- | --- |
| agent | A Slack channel or a Slack workspace |
| proxy profile | A Claude Tag Bundle |
| proxy rule | A domain entry, or the hosts and paths that get a Bundle credential |

Four events cover the life of a channel or workspace. Setting one up records `ccr_agent_created`, and `ccr_agent_slack_binding_created` marks it being set up and tied to its Slack IDs. A change to one of its settings records `ccr_agent_updated`. Its removal records `ccr_agent_deleted`.

Three more events concern the Bundle as a whole. The feed records `ccr_agent_proxy_profile_bound` when a Bundle is attached and `ccr_agent_proxy_profile_unbound` when it is detached. Edits to a Bundle's instructions, repositories, or plugins record `ccr_agent_proxy_profile_updated`. When the Claude Tag API attaches a Bundle, `ccr_agent_proxy_profile_bound` is the only event recorded.

With the vocabulary applied, the names can be read directly. In `ccr_agent_proxy_profile_unbound`, "proxy profile" means a Bundle, so the event reports a detached Bundle. In `ccr_agent_deleted`, "agent" means a Slack channel or workspace, so the event reports that one was removed.